**What do people typically use Unstructured Transform for? I'm trying to work out whether it fits what my team does.**

The Claude marketplace listing for the Unstructured Transform plugin names five common uses:

- feeding specification PDFs into a coding task
- grounding answers in policy or contract documents
- building a searchable Q&A corpus over enterprise files
- pulling structured fields from forms, invoices or contracts against a JSON schema
- preparing large document sets for a RAG (retrieval-augmented generation) pipeline

Contracts appear twice in that list, once as material for grounding answers and once as documents to pull structured fields from. The listing presents these five as common uses of the plugin.